**I'm not a maintainer of anthropics/claude-cookbooks. Am I right that CI won't give my PR the same API testing a maintainer's gets?**

That's right. The Claude Cookbooks contributing guide states that external contributors will have limited API testing, and the reason it gives is to conserve resources. In its list of what the GitHub Actions workflows do, testing notebook execution is marked "(for maintainers)". The other listed steps carry no such label: validating notebook structure, linting with ruff, checking links, and Claude's review of code and model usage. The guide also describes an optional local test of notebook execution with `jupyter nbconvert`, which requires an API key.